**Saving agent sessions to your own backend**

A team that runs a Claude Agent SDK agent as a service may want its sessions kept in a backend that the team operates. A session here is a run of the agent loop, in which Claude receives a prompt, calls tools, and returns a result. The SDK capability that makes this persistence to your own backend possible is called session storage.